# Worked example: sizing a 3,000-project tagging job on the Claude Admin API

A platform team wants to tag 3,000 Claude projects with two existing tag keys, `team` and `cost_center`, and first needs 120 new values on the `cost_center` list. It uses the Admin API project tag endpoints, which are in beta (header `ce-project-tags-2026-10-09`).

**Request count.** Each request adds one value or names one project.

| Work | Requests |
| --- | --- |
| Add 120 values | 120 |
| Set both tags on 3,000 projects, one request each | 3,000 |
| Total write requests | 3,120 |

Both tags fit in a single request per project, because a request to set tags can name as many as 64 tag keys, removals included. All 3,120 requests count toward the organization's Admin API rate limit, so the team paces the job around it.

**Limit check.** The `cost_center` list must stay within 250,000 active values. The job adds no tag keys, so the cap of 64 active keys per organization is unaffected. A project that already has 15 tags and neither new key would end at 17, past the maximum of 16. Tags whose key is archived count, and removing one of them makes room.

**Expected Activity Feed entries.** If every request changes something, the Compliance API Activity Feed gains 120 activities of type `claude_project_tag_key_values_updated` and 3,000 of type `claude_project_tags_updated`. The count can fall short when a request returned `503` but still made its change, because that request might have no activity.

**Reporting date.** The team waits before checking reports. Tag changes can take hours to arrive, and usage in the meantime can land under the earlier value or under no value. That usually corrects within 1 or 2 days.